Claude Fable 5.2, Claude Mythos 5.2, Claude Fable 5.1, Claude Mythos 5.1, Claude Fable 5, and Claude Mythos 5 all use one tokenizer, the component that splits input into tokens. It is the tokenizer that arrived with Claude Opus 4.7. Because these six models share it, a given prompt comes to the same number of tokens on each of them when measured with Claude's token counting endpoint.